**Q: I was planning to type our whole review checklist into Claude Tag's channel memory so it always knows the rules. That's the right place for it, isn't it?**

For document reviews, keep the checklist as a document instead. Put it somewhere Claude can read it: either in the connected tool, such as Google Drive, Notion, or Confluence, or linked in the Slack channel. That is the recommended approach rather than re-describing the checklist's contents in channel memory.

Then refer to it by name in your `@Claude` message, for example "review the launch announcement doc against the review checklist." Claude can reach only what the connected account can see in a connected tool, so a checklist stored there has to be visible to that account.